To let an Anthropic-hosted Claude in Microsoft Foundry deployment accept IDs of user profiles from your Claude API organization, gather two identifiers. The first is the ID of the organization where your user profiles are created. The second is the Azure tenant ID of your Foundry resource. The link between the organizations isn't ready until you receive a confirmation, and both the request and that confirmation go through your Anthropic account team.